**Q: Why does the math-proof solo skill bother with a notes file? Couldn't Claude just think the whole thing through and then answer?**

The skill's reasoning rests on output limits. A `/math-proof:solo` run in Claude Code is a conversation that can span many messages, and each message has a bounded output allowance. According to the skill, that allowance also covers Claude's private reasoning and is "far smaller than a hard problem deserves." A message spent entirely on reasoning, with nothing written, gets cut off. Only what has been written is guaranteed to carry into the next message, so the skill says unwritten reasoning should be assumed lost. The notes file, `notes.md` in the run directory, is where results are saved so that they survive a cutoff.